Fin, Intercom's AI agent, has Claude integrated around four capabilities that Anthropic's Intercom case study calls the four pillars of high quality AI support. Knowledge means Fin uses a company's entire knowledge base to generate accurate answers. Behavior means it keeps each business's tone of voice while following specific policies and procedures. Actions means it does things on behalf of customers, from processing refunds to managing account changes. Insights means it gives visibility across the whole support operation through AI-generated analytics.